**Five misconceptions about grading an eval**

Each claim below sounds reasonable to someone building an eval for a Claude API application, and each can produce misleading scores.

**"The prompt tells the model not to open the answers file, so the answers are safe."** An instruction not to look is no defence. Ground truth must be structurally out of reach of the model under test: absent from sandbox files, checked-out repos, leftover commit history and any grader prompt it can see, and unreachable on the open web if the model has search.

**"The mean score summarises everything."** A mean suits typical-case quality. For rare, high-stakes behaviour such as deleting data or taking an irreversible action, easy cases dilute it, and fail-on-any or worst-case aggregation reflects the risk better.

**"Heavier penalties for mistakes always make the eval stricter in a useful way."** Once trying and stumbling costs more than succeeding earns, the best policy is to do nothing. Set partial credit and penalties so that no degenerate policy comes out on top.

**"Grader mistakes hit every variant equally, so they cancel."** A grader that often fails correct outputs has blind spots, and the eval then partly measures which variant happens to match them. Read a handful of outputs marked wrong. If more than roughly one in ten look like the grader's error, fix it before any full pass.

**"All the noise comes from the model."** Grade the same output twice. A changed result means the grader contributes variance of its own on top of the model's, and that variance should be measured and reported.